# Pull request description: save charts returned by an MCP tool

**Summary.** This Python change asks `claude-opus-5-6` for a chart through the MCP connector, the beta Messages API feature that reaches remote Model Context Protocol servers with no MCP client of our own. The server is one we trust, which matters because Claude sees its images before our code does and they can hold text meant to steer it.

```python
import anthropic

client = anthropic.Anthropic()
messages = [{"role": "user", "content": "Plot signups by week."}]

response = client.beta.messages.create(
    model="claude-opus-5-6",
    max_tokens=4096,
    messages=messages,
    mcp_servers=[{
        "type": "url",
        "url": "https://example-server.modelcontextprotocol.io/sse",
        "name": "example-mcp",
        "authorization_token": "YOUR_TOKEN",
    }],
    tools=[{"type": "mcp_toolset", "mcp_server_name": "example-mcp"}],
    betas=["mcp-client-2026-11-21"],
)

for block in response.content:
    if block.type == "mcp_tool_result":
        for item in block.content:
            if item.type == "image":
                print(item.source.media_type, len(item.source.data))

messages.append({"role": "assistant", "content": response.content})
```

**Choices reviewers may ask about**

- The toolset's `mcp_server_name` repeats the server's `name`. Swap in the URL and token of a server that can draw charts.
- The loop searches for `mcp_tool_result` by `type`, since `mcp_tool_listing` blocks may come first in the response. Pictures live in that block's `content` as `image` blocks whose `source` has `type: "base64"`, a `media_type` such as `image/png`, and `data`.
- The inner test is on `type` too. If the API omits a picture, the response carries on and a `text` block fills the slot, for us and for Claude. It reports the omission, but the phrasing can change, so we never match on it.
- The last line stores the assistant turn unmodified. Follow-up calls have to keep `mcp-client-2026-11-21`: with an image in an `mcp_tool_result` block, a different `mcp-client` header gets a 400 error.

**Known constraint.** Replayed images count toward each request's image limits.